How a target's contract renews, and who may end it without cause, are captured separately in the M&A diligence schema of Anthropic's claude-for-legal tabular-review skill. A no-cause exit may be open to nobody, to either party, to the target alone or to the counterparty alone (`none`, `either_party`, `target_only`, `counterparty_only`), and that answer belongs in `termination_for_convenience`. Renewal is sorted with a different list:

```yaml
      options: [none, annual, fixed_period, evergreen]
      prompt: "Does the agreement auto-renew? On what cycle?"
```

That second list belongs to the column called `auto_renewal`.